Missing file settings on the Inference hooks page, together with a **Check prompts and tool calls** switch that can't be turned off, can be a matter of organization type. Within Claude Enterprise, both restrictions apply to organizations on a HIPAA-ready Enterprise plan and to a few other kinds of organization. An organization that had the beta file checks running and then moves to the HIPAA-ready plan loses them, without the settings page announcing it.